Suppose an agent's sandbox is meant to bill one customer only, yet its Claude API requests turn out to be authenticated with an API key. With Linked billing in the Claude Platform OAuth beta, this happens when a key and the customer's OAuth access token share a process. Two kinds of client drop the token in favor of the key: the `ant` CLI, and SDK clients that get the token from the `ANTHROPIC_AUTH_TOKEN` environment variable. Such a request isn't confined to the customer any longer. The variable to unset is `ANTHROPIC_API_KEY`.